**Roles for enabling, creating, and viewing smart reports**

Smart reports, the Claude Enterprise feature that analyzes how a team uses Claude, have different role requirements for different actions. Enabling them for the organization requires a Primary Owner or Owner. Creating and viewing reports is open to a wider set of roles: Primary Owner, Owner, Admin, or a custom role with Analytics view access. Delegates given scoped access can also create and view reports for the groups, departments, or cost centers assigned to them.